The bill went up, not down, after a developer at a bike-share company told its repair-ticket agent to discard older tool output. Each session handles only a small batch of tickets.

Anthropic saw a similar pattern on August 19, 2026, with a short 20-issue triage job on Claude Sonnet 5. With only prompt caching and input trimming (image resizing and tool search), a run cost $0.42 USD. None of three context lifecycle levers paid off on top of that:

- Context editing, set to clear tokens once the prompt passed 20,000, cost 73% more.
- Compaction ran once near the end of each run and cost 7% less, which counts as no change under Anthropic's 10% rule.
- The prune rewrote nothing, since no search result exceeded its 2,000-character threshold.

For sessions this short, the developer should keep caching and trimming and drop the clearing.